**Q: I'm setting up @Claude in our chat workspace and I see GitHub repos mentioned in two places in the admin configuration. Is one of them redundant?**

Neither is redundant. The `config-guide` skill of the claude-tag-troubleshoot plugin, found in Anthropic's claude-tag-plugins GitHub repository, describes two separate settings that control repository access for @Claude, and it notes that they are easy to confuse. The first is repository permissions, which live on an identity profile and give a session the ability to reach specific repos. The second is default source repos, which live on an agent scope and decide which repos get cloned automatically into new sessions. One governs what a session is allowed to access, and the other governs what is already checked out when it starts.